**`/status` and runner warnings for self-hosted environments**

The `/status` command in Claude Code on the web shows more in sessions on self-hosted environments since Claude Code 2.1.334: it lists the environment and machine names and IDs, with a copy button for each ID. The release also added a warning to a self-hosted environment's admin details. It appears when some runners are too old for a model, and it names the model and the minimum Claude Code version.